Graceful degradation and per-request flexibility were the two goals behind leaving capability negotiation out of the original design for tasks in the Model Context Protocol (MCP). Tools, resources and prompts require capability negotiation, while tasks, a primitive for sending a request now and fetching its result later, were designed to work without it. This decision comes from SEP-1686 (Tasks), created 2025-10-20, a Final proposal kept as the historical record of the experimental tasks feature in the `2025-11-25` specification. The current MCP specification and its changelog hold the authoritative requirements.